At a parcel delivery firm, Lucas gave an agent a tool of his own for tracking shipments. He is now generating a help page for colleagues and wants to pull the tool's purpose and parameters straight from the agent's definition.

Managed Agents returns that in the agent object from `POST /v1/agents`, a Claude API beta that needs `anthropic-beta: managed-agents-2026-04-01`. A custom tool in the `tools` array has `type: "custom"`, a `name`, a `description` and an `input_schema`, the JSON Schema for its input parameters. The schema has `type: "object"`; `properties` (a map or null) and `required` (an array of strings or null) are both optional, so his generator must cope without them.

```json
{
  "type": "custom",
  "name": "track_parcel",
  "description": "Look up a shipment by tracking number.",
  "input_schema": {
    "type": "object",
    "properties": {"tracking_number": {"type": "string"}},
    "required": ["tracking_number"]
  }
}
```